To see how the memories in a Claude Managed Agents memory store changed over time on Amazon Bedrock, a developer needs the store's `memstore_...` ID. That ID goes into the URL path as `memory_store_id`, followed by `/memory_versions`, and the HTTP method is GET. The operation that answers this request is List Memory Versions, which is in beta.

```http
GET /anthropic/v1/memory_stores/memstore_01Wf3kQ8tZxB2mVr7HcJ4aNd/memory_versions
```